`granular-scopes.md` is a reference file in the OAuth skill of the Zoom plugin, a partner-built Claude plugin kept at `partner-built/zoom-plugin` in the anthropics/knowledge-work-plugins GitHub repository. The file consists of tables that pair each Zoom API endpoint with its granular OAuth scopes, and it cites developers.zoom.us/docs/integrations/oauth-scopes-granular as its origin. Its Zoom Phone scopes share one shape: the `phone` prefix, an action, a resource, and an optional `:admin` or `:master` suffix.

```
phone:<action>:<resource>
phone:read:audio
phone:update:blocked_list:admin
phone:write:call_handling_setting:master
```